Novelists use a desktop manuscript editor on trains, where tunnels cut the connection. When the Claude agent's updates stop arriving, the editor either announces "critique finished" with half the notes or crashes with a cancellation error.

Both symptoms come from how the Claude Managed Agents event stream behaves. It can close or throw before the turn is over, and in the C# SDK (methods under `client.Beta`) a stalled stream throws `TaskCanceledException`. The read loop should track whether it saw the turn end, through a terminated event or an idle whose stop reason isn't `requires_action`:

```csharp
if (!done) throw new IOException("The stream ended before the turn did; reconnect.");
```

On either failure, the editor reconnects. It opens a new stream with `client.Beta.Sessions.Events.WithRawResponse.StreamStreaming(session.ID)`, checks the session's status and history, and continues from there. It does not send the writer's message a second time.